**Q: Last time I checked, on version 2.31.0, the Anthropic Java SDK had nothing for running Managed Agents sandboxes on our own infrastructure. Still true?**

That changed two releases after the one you checked. Version 2.33.0 of the Anthropic Java SDK, released on 2026-05-19, added client support for self-hosted sandboxes in Claude Managed Agents, and it came with sandbox helpers. Version 2.31.0 (2026-05-11) predates the feature, so upgrade to 2.33.0 or later. A related addition followed in version 2.57.0 (2026-08-19), which added self-hosted sandbox memory together with Managed Agents web search config.